A `dispatcher.retentionDays` value above `0` is the precondition for recording an agent's pause in self-hosted Claude Managed Agents on Kubernetes. While the setting isn't above `0`, the dispatcher records no pause. The dispatcher makes its check at 5-minute intervals, and the record matters because the setting's days restart from zero only when it exists. A release caveat applies as well: anyone on a release other than the latest should check whether this setting can delete files during a pause.